# Leadership Briefing: Milestones for Offering EFS

This briefing outlines what a company passes through on its way to offering Enterprise Frontier Safeguards (EFS) to customers on Claude Platform. A launch on Amazon Bedrock uses a separate procedure and would need its own plan.

**Milestone 0: reading and planning.** Ahead of any acceptance, the team studies what getting access to EFS changes and what can block EFS for the company's internal organization. Where customers' traffic includes protected health information (PHI), a plan for splitting that traffic comes first.

**Milestone 1: terms accepted.** This takes place in the Verification Portal, and it is where PHI can change the project's course. EFS isn't available to an organization that processes PHI, while confirming that an organization processes none removes HIPAA readiness as an option for it. Two outcomes deserve attention:

- The portal creates or links another organization for customer use. All later milestones then happen in that organization.
- The company's organization processes PHI and the portal proposes no alternative. Work stops until the Anthropic account team has been asked.

**Milestone 2: access checked.** The evidence is visible in the Claude Console. With the customer-traffic organization selected, the Programs page at platform.claude.com/settings/programs shows a **Configure** button on **Enterprise Frontier Safeguards**. A missing button right after acceptance calls for a reload a few minutes later.

**Milestone 3: bucket connected.** The company links its storage bucket.

**Milestone 4: workspace created.** The team creates the workspace that has EFS on.

For status reports, the **Configure** button is the concrete item to cite for milestone 2, since it means the organization has access to EFS.